# Exercise: print an inventory of a Managed Agents session in Go

**Task.** Given a Claude Managed Agents session and a client from the Anthropic Go SDK, print two reports without downloading anything: the resources attached to the session (for example, uploaded files) and the files listed for that session.

**Solution.**

```go
fmt.Println("Attached resources")
listed, err := client.Beta.Sessions.Resources.List(ctx, session.ID, anthropic.BetaSessionResourceListParams{})
if err != nil {
    panic(err)
}
for _, entry := range listed.Data {
    fmt.Println(entry.ID, entry.Type)
}

fmt.Println("Session files")
files := client.Beta.Files.ListAutoPaging(ctx, anthropic.BetaFileListParams{
    ScopeID: anthropic.String(session.ID),
    Betas:   []anthropic.AnthropicBeta{anthropic.AnthropicBetaManagedAgents2026_04_01},
})
for files.Next() {
    f := files.Current()
    fmt.Printf("%s %q downloadable=%v\n", f.ID, f.Filename, f.Downloadable)
}
if err := files.Err(); err != nil {
    panic(err)
}
```

**Discussion.** The halves are consumed differently. The resource call returns a value and an error immediately, and the program ranges over `listed.Data` to read each entry's `ID` and `Type`. The file call returns an auto-paginating iterator driven by `Next()` and `Current()`, and its error is read from `files.Err()` after the loop finishes.

The session ID also enters by different routes. It is a positional argument of `Resources.List`, but for files it goes into the `ScopeID` field of `anthropic.BetaFileListParams`, wrapped in `anthropic.String`. That struct also names the managed-agents beta in `Betas`, through the constant `anthropic.AnthropicBetaManagedAgents2026_04_01`.

**Follow-up question.** The inventory runs right after the session goes idle, and a file that the agent was asked to write is not in the second report. Is it lost?

**Answer.** Not necessarily. A session's output files may need a few seconds after the idle transition before they are listed, so the file listing should be run again.